The beta namespace for user profiles in Anthropic's SDKs and CLI adds a user profiles beta to the `anthropic-beta` header on its own in some releases. That beta hides `enforcement_status` and `enforcement_actions`, the Claude API fields that report restrictions and bans on an end customer's profile. Move to the non-beta namespace:

| Language | Replace | With |
| --- | --- | --- |
| Python | `client.beta.user_profiles` | `client.user_profiles` |
| TypeScript | `client.beta.userProfiles` | `client.userProfiles` |
| C#, Go | `client.Beta.UserProfiles` | `client.UserProfiles` |
| CLI | `ant beta:user-profiles` | `ant user-profiles` |